After a year of sending grant applications to Claude, an arts foundation's Rust service has a spreadsheet of upload IDs that someone maintains by hand. Nobody trusts it, and staff want to see what has been uploaded, inspect one entry and remove applications from closed funding rounds.

Claude Platform's Files API covers those chores. In the Anthropic Rust SDK, `client.files()` has three methods beyond `upload` and `download`:

- `list`, for listing files
- `retrieve_metadata`, for a file's metadata
- `delete`, for removing a file

A cleanup routine can call `list` to see what is there, use `retrieve_metadata` to check an entry before acting on it, and call `delete` on the ones from finished rounds. All three are reached through the same `client.files()` value that the service already uses for uploads, and the Files API requires no beta header in Rust.